**Q: My understanding is that the buying-committee roles are always just guessed from job titles. True?**

Not always. The account-research skill in the Common Room plugin maps each contact to one of five roles: Champion, Economic Buyer, Technical Evaluator, End User or Gatekeeper. Its first choice of evidence is the contact's Spark persona, which Claude retrieves from Common Room along with title, scores and recent activity. When that persona is present, Claude is told to use it.

Inference is the fallback. If a contact has no Spark persona, Claude infers the role from both title and activity, not title alone, and it must say that the role is inferred.